**What Windsor.ai for YouTube & Video Measures**

Windsor.ai for YouTube & Video is a plugin in the Claude marketplace. Its maker is Windsor.ai, and it brings YouTube channel analytics into Claude through Windsor.ai, using tools built for video. The plugin is read-only. Its analytics can be sorted into five groups, each of which answers a different question about a channel.

*How did the channel perform each day?* The plugin reports daily figures for views, watch time, average view duration, likes, comments and shares, together with subscribers gained and subscribers lost.

*Which videos led?* Top videos can be ranked in three ways: by views, by watch time or by engagement.

*Who is watching, and how did they arrive?* The audience is broken down along five dimensions, which are age, gender, country, device and subscribed status. The plugin also shows traffic sources and the YouTube search terms behind them.

*How does one video hold its viewers?* For an individual video, the plugin can show the retention curve.

*How do other channels compare?* The last group looks outside the user's own channel. The plugin compares competitor channels under two conditions: the channels are public, and the user follows them.

The five groups work at different levels. Daily metrics and audience breakdowns describe a channel, rankings describe its leading videos, the retention curve describes a single video, and the competitor comparison sets several public channels side by side.